Deepgram's incident-response skill is Claude Code with access to Loki and Prometheus. When a customer reported a sustained text-to-speech degradation, a Deepgram engineer pointed the skill at the problem. It returned the correct diagnosis, a low-baseline server-side stream error and not an outage, along with the exact client-side fix, reconnect-on-1011. This corrected the engineer's earlier guess, and the reply went out signed "Sent using Claude."